Create key is the control on the API keys page of the Claude Console that starts making a new Anthropic API key. After clicking it, the user fills in a dialog with the key's details. The Console may first ask where the code runs, and the dialog fields that appear depend on the user's organization and role.